**Walkthrough: two guards for adding Claude to a logged-in account (Python)**

An emailed sign-in link can trick a browser into logging in to the wrong account. If your site then links Sign in with Claude (beta) to that account, the user's later sign-ins land there. The flow therefore starts from a `POST` form instead of a plain link. The form carries CSRF protection with a token tied to the session, displays the account's verified email address so the user sees which account is involved, and can't be framed by other sites.

These helpers show the two account checks. `session` stands for your server-side record of this browser's session, and `values` holds `state`, `nonce` and the code verifier.

```python
def on_form_submit(form: dict, session: dict, values: dict) -> None:
    current = session.get("account_id")
    if current is None or form.get("account_id") != current:
        raise ValueError("account mismatch")
    session["pending_link"] = {"account_id": current, **values}

def before_code_exchange(session: dict) -> dict:
    pending = session["pending_link"]
    if session.get("account_id") != pending["account_id"]:
        raise ValueError("account changed")  # redirect to your error page
    return pending
```

The first guard continues only when the form's account ID equals the logged-in account. Redirect from the form with status 302 or 303, because a 307 sends the form's contents on. If your Content Security Policy has a `form-action` directive, list `https://auth.claude.com` in it.

The second guard runs before the code exchange. A different account, or no logged-in account at all, means an error page and no exchange.

After the ID token is validated, don't search by email. Save the token's `sub` on the stored account, unless another account has it already, in which case show an error. Then delete `pending_link` so that its values can't be used again.